Giving below-level students a shorter text, simpler vocabulary or fewer sources makes a social studies lesson easier without moving them toward grade level. The approved alternative keeps the grade-level source task and adds support, such as a guided SOAPS frame that prompts students on Source, Occasion, Audience, Purpose and Subject. The contrast illustrates R3, "Teach-up via prerequisites," in the `k12-lesson-differentiation` skill of anthropics/k12-teacher-skills.